A podcast production tool briefs its agent with several messages before work begins: the show's style, the episode notes, and then the request. The developer currently loops over them with one request each and wonders how many could travel together.

Session creation in Claude Managed Agents (beta) takes an optional array named `initial_events`, holding events to send to the new session. It accepts at most 50 events and processes them in order. Only two types are supported, `user.message` and `user.define_outcome`. A short briefing fits easily in Python:

```python
session = client.beta.sessions.create(
    agent=agent.id,
    environment_id=environment.id,
    initial_events=[
        {"type": "user.message",
         "content": [{"type": "text", "text": "Our style is informal and brief."}]},
        {"type": "user.message",
         "content": [{"type": "text", "text": "Draft the episode description."}]},
    ],
)
```

The style message is handled before the request because it comes first in the list.